**Questions from a Java developer new to Claude Models on Google Cloud (Google managed)**

*I was told we use the Google managed offering. How do I begin?*

Install an SDK, then make your first request. Those are the two getting-started steps for Claude Models on Google Cloud (Google managed), the offering in which Google operates Claude models as part of its Agent Platform. The SDK is the Anthropic SDK for your language, and in Java this offering uses `VertexBackend`.

*What should I get right in that first call?*

Check the model ID. Claude 4.6 and later models use their Claude API IDs. Models earlier than Claude 4.6 put `@` in place of the hyphen before the snapshot date, as in `claude-haiku-4-5@20251001`. The request URL ends in `:rawPredict`, or in `:streamRawPredict` when streaming.

*I found an IAM reference that covers permissions, roles and audit log types. Does it describe my access?*

If it is "IAM permissions for Claude Models on Google Cloud (Anthropic managed)", it describes the other offering, where Anthropic operates the Claude API. That reference lives at https://platform.claude.com/docs/en/api/claude-models-on-google-cloud-anthropic-managed-iam-permissions and documents the Anthropic managed offering's IAM permissions, its IAM roles and its audit log types. IAM roles are how Google Cloud grants access, and yours are Agent Platform IAM roles.

*Both offerings accept Google Cloud credentials. Why are the roles different?*

The credentials are common to both, including Application Default Credentials, but each offering is granted separately through its own roles. `roles/claude.admin`, `roles/claude.user` and `roles/claude.viewer` grant access to the Anthropic managed offering. The reference above becomes the one to consult if your team moves there, where Java code uses `GoogleCloudBackend` instead.